Marcus uploaded the Claude package to Microsoft Intune as a line-of-business (LOB) app and assigned it to the sales department. The install is failing for the salespeople, who have standard accounts without admin rights.

The cause is the packaging. The Claude Desktop for Windows MSIX is per-user, so an Intune LOB upload installs it in user context rather than machine-wide, and that install fails for standard users who lack admin rights.

For machine-wide deployment, Marcus needs to run `Add-AppxProvisionedPackage` against the package:

```powershell
Add-AppxProvisionedPackage -Online -PackagePath "Claude.msix" -SkipLicense -Regions "all"
```

Intune LOB can't run this command on his behalf. He has two ways to deliver it: pre-stage the package on target devices before users sign in, or send the command through a Win32 app or a PowerShell script wrapper.